**First input ready: the moment a strict call appears in the stream**

A client streaming from the Claude API sees the block for a strict tool call begin once the call's first input is ready. Take a `get_weather` tool defined with `strict: true`: its block opens only when there is input to deliver, whether parameters follow individually or everything lands together at the end of the call. The block whose start is tied to input readiness in this way is the `tool_use` block.